A dentist named Omar suspects that part of his practice's monthly advertising money goes nowhere. He is also closing for two weeks in August and wants the ads stopped, then started again when he returns. Is one tool suited to both jobs?

According to its Claude marketplace listing, the AdWhispr Ads & Marketing Agent plugin is meant for exactly these requests. The listing names the occasions for using it: when a user wants to see how campaigns are doing, find wasted spend, pause or resume a campaign, change a budget or targeting, or launch a new campaign. It adds two research questions, namely who the user's competitors are and what ads are working. Omar's suspicion matches finding wasted spend, and his holiday matches pausing a campaign and resuming it later. He makes these requests from chat, against his own ad accounts.